Rampify, a Claude marketplace plugin for SEO and AI search visibility, requires a Rampify account with a site added to it. The account is free to start. Keyword volumes and other data that Rampify buys are paid for with data credits. Users get 200 credits free to start, and paid plans add a monthly allowance.